**We're far below 300 session creates a minute. Is that the only ceiling left to watch?** *New to Claude Managed Agents, and I assumed the RPM table was the whole story.*

It covers half of it. A Managed Agents (beta) workload meets two kinds of limits. Calls to the Managed Agents endpoints themselves, such as creating or listing sessions, count against per-organization requests-per-minute (RPM) limits, and those are separate from your Messages API token limits. The model inference that runs inside a session is metered differently: it still draws from your organization's standard ITPM/OTPM limits (input and output tokens per minute). A modest number of busy sessions can therefore press on the token limits while your endpoint RPM stays low, so track both.